Lookback, in Claude's prompt caching, has a narrow reach: it finds only cache entries that earlier requests wrote at their own breakpoints. A breakpoint is the block marked with `cache_control`, and writes occur nowhere else. Stable content sitting behind the current breakpoint is not discovered just because it is unchanged. Unless a previous request placed a breakpoint there and wrote an entry, the lookback has nothing at that position to find.